**Design note: a repeatable setup for one-page, many-version work in Claude Cowork**

*Goal.* Convert each page in a series into a finished file for every audience, without rewriting the brief each time. Claude Opus 5.5 supports this by reading a photographed or scanned page closely enough to catch captions, diagram labels and small text. The audiences can be students at different reading levels, trainees with different experience, new hires in different roles, or different groups of customers.

*Inputs.* Each run needs three pieces of context:

1. The page, as a photo, scan or PDF.
2. The standards or learning objectives that the materials should map to.
3. Rules for each version: how many there are, what changes and what stays the same.

*Observation.* Across a teaching unit, the page differs from run to run while the standards and rules can be reused. Outside a project, the files must be uploaded and the rules restated in each new conversation.

*Design.* Create a Claude project for the unit. The standards and version rules go into project instructions, written once. The unit's pages go into the project's files and stay there.

*Loading files.* Pages can be dragged into the project. Users of the desktop app can also point the project at the unit's folder, so Claude reads the pages from their computer.

*Per-page prompt.* With that in place, a full set of files for any page takes one short request:

```
Build the deck, three reading handouts, and exit ticket for tectonics-textbook-p218-219.jpg. Use the standards and version rules in project instructions.
```

The exit ticket named there is a short worksheet that checks the standard.